**Q: Guessing type names in `Anthropic.Models.Beta.Messages` is wearing me out. Is there any pattern I can memorize?**

There's a workable rule for Anthropic 13.1.0, the C# SDK package for the Claude API, though the prefix is applied inconsistently.

Message and block types carry `Beta`: `BetaUserMessageParam`, `BetaMessage`, `BetaToolUseBlock` and all block param types.

These names go without it: `MessageCreateParams`, `MessageCountTokensParams`, `Speed`, `Display`, `Effort`, plus helper unions such as `Tool` and `ContentBlock`.

One entry can mislead you. An unprefixed `ContentBlock` helper union exists in the beta namespace, yet the blocks of a beta response are `BetaContentBlock`. The unprefixed group is also the one that turns ambiguous (CS0104) when a file imports `Anthropic.Models.Messages` as well.